Hobbyists chat with a 3D-printing helper about a part, and once they pair a printer, the helper gains "start job" and "check nozzle temperature" abilities. The code appends both to the request's `tools` list, and cache reads fall to nothing at that moment.

Tool definitions render first in a Claude API prompt. Adding, removing or reordering them invalidates the tools, system and messages caches together.

The cache-preserving route is a `tool_addition` block, with `tool_removal` for when the printer disconnects. These blocks travel in a system message inside `messages`, after the cached prefix, while the top-level `tools` list stays unchanged. Either beta header enables them: `mid-conversation-tool-changes-2026-07-01` or `inline-tools-2026-09-15`.

They are supported on Claude Opus 4.8, 5, 5.5 and 5.6, Fable 5, 5.1 and 5.2, Mythos 5, 5.1 and 5.2, Sonnet 5.5 and 5.6, and Haiku 5.5. Claude Sonnet 5 does not support them.